**Q: Model menu just said "Default · Set by admin" when I made my scheduled task in Claude Code Desktop. How do I see the actual model?**

Run the task and read the name from its session. That label means your organization set a model in managed settings and Desktop couldn't name it in the menu.

1. Go to the task's detail page, which opens after you click **Create**.
2. Click **Run now**, which runs the task at once.
3. Open that run's session.
4. Check the row under the prompt box, where the model's name is shown.

**Run now** carries out the task's instructions, so this check is a real run.